**Which PHP SDK version creates, renames or configures a Bundle**

Creating a Bundle, giving it a new name, or working with its credentials and domains from PHP became possible on 2026-12-22, in version 1.25.0 of the Anthropic PHP SDK. Read-only repositories for a Bundle came eight days earlier, in version 1.21.0 on 2026-12-14. The resource that all of these additions apply to is the Claude Tag Bundle.